Rule 3 of a measured latency search sets the cost limit per task and applies it to whole configurations. The search compares many latency changes to a Claude API workload on an eval, and a configuration is one combination of model, effort and thinking. A cost per task that falls within the noise of the limit counts as within the limit. The phrase "no more than today's cost", which describes one of the two results the search chooses, is read with the same allowance.